Leaving a setting out means "no change" in a direct request to the Claude Tag API (beta, for Claude Enterprise organizations only), but it means "clear" in the Anthropic Terraform provider. Omit `model` from a Slack channel resource, and the apply erases the stored value permanently, leaving the channel to inherit. `enabled`, `instructions`, `environment_id`, and `guest_policy` get the same treatment, on channels and workspaces alike, and applying `settings = {}` wipes all five together. These values live in the `settings` argument, which both the channel and workspace resources require.